Priya maintains internal tooling at a logistics company, and the add-on she wrote for Claude Code works only in part. One of its calls throws an error and one of its approvals has no effect, yet she finds nothing wrong with the syntax.

Her add-on is a mod, plugin code that adds commands, drawings or behavior changes to Claude Code through hooks. Claude Code has a built-in guard, and the guard can refuse a whole mod, one of its answers, or one of its calls. That explains why some parts run and others don't.

Priya should read the refusal text closely. Some guard messages, though not all, name the option that her organization's administrator sets to change the rule, such as `allowManagedModsOnly`. When one is named, she knows which option to raise with the administrator.